Worried that conversations would vanish before she could debug them, the developer of a houseplant-care chatbot races to copy each transcript into her own database the second a chat ends.

The rush is unnecessary. Her bot runs on Claude Managed Agents (beta), where sessions are stateful resources and transcripts persist until she deletes them. Removing old ones is a step she takes herself.

Managed Agents is also not eligible for zero data retention, abbreviated ZDR. That rule has a single exception: self-hosted Managed Agents under Legacy ZDR. Both parts of the exception have to hold, so an Anthropic-hosted setup such as hers does not qualify. The endpoints that this data handling status applies to are `/v1/agents`, `/v1/sessions` and `/v1/environments`.